**Just installed the GoodMem plugin. How do I point it at my account?**

After installing, you configure your GoodMem credentials in one of two ways. The first is to set two environment variables:

```
GOODMEM_BASE_URL
GOODMEM_API_KEY
```

The second is to say "configure GoodMem" in chat, which lets you set the credentials interactively. Either route works, so environment variables are not mandatory. Once the credentials are in place, you can try a prompt such as "Create an embedder using OpenAI text-embedding-3-small". The plugin's `/goodmem:help` command offers setup guidance if you need more direction.